Devika administers Claude Code for a logistics company and has set several values centrally. A developer on the routing team asks why an option he sets in his agent's code has no effect on company machines. Devika, for her part, wants to know whether code can undo her choices.

Both questions come down to one rule in the TypeScript Agent SDK: if a managed policy setting and a programmatic option (a value passed in code) set the same key, the managed value applies. The developer's option loses because her policy already sets that key, so the value has to change in the managed policy, not in his code.

The rule has exceptions. One of them is an `effortLevel` passed to `applyFlagSettings()`, so Devika should not assume that a managed value beats every programmatic one.